A dropped connection halfway through listing Compliance API results does not cost a client its place. Failures of this kind, along with timeouts and 5xx responses, leave the position unchanged, and resending the identical request is the right recovery. This works because Anthropic's Compliance API keeps cursors and page tokens from successful pages valid for reuse, apart from local session endpoint page tokens after a longer pause. Store each page first, then switch to the cursor that points beyond it.